An exception caught by one of the email-agent demo's example action handlers (`anthropics/claude-agent-sdk-demos`) becomes a returned value instead of being thrown again. A handler is the TypeScript function that runs a one-click chat action, and its catch block builds an `ActionResult` with `success: false` whose message includes `error.message`. Just before returning, it logs the failure with the same method that reports ordinary progress, `context.log`, adding the argument `"error"`.

```typescript
} catch (error) {
  context.log(`Failed to label urgent support emails: ${error}`, "error");
  return {
    success: false,
    message: `Failed to label urgent emails: ${error.message}`
  };
}
```